The "Goldilocks Test" is the set of diagnostic questions in Phase 3 of the Parameter Fixation Strategy, from the scientific-problem-selection skill in Anthropic's Bio-Research plugin. It treats more than two fixed parameters (project choices that must stay) as too many. Four questions probe for that condition: whether the scientist is forcing a technique-application match, whether everything fails if one assumption fails, whether the scientist is more attached to how than to what, and whether the project sounds like "Use X to do Y in Z."